**Acceptance criteria in Claude Code prompts**

Acceptance criteria are the conditions that tell Claude Code what "done" looks like for a task. They can be very short. Typical examples are "tests pass," "matches the style of the other handlers" and "no new dependencies." The criteria belong at the start, in the request itself, because stating them up front is more efficient than going through several rounds of revision afterward.